**When the login runs out halfway through**

Elena refactors a large Java service with Claude Code over long afternoons. Her AWS single sign-on session expires partway through, requests start failing, and she has resorted to a phone alarm that reminds her to log in again.

The Claude Code setting `awsAuthRefresh` replaces the alarm. On Claude Platform on AWS, the Anthropic-operated Claude API with AWS authentication, it holds a login command. When SSO credentials expire mid-session, Claude Code re-runs that command and retries instead of failing. Elena adds it to a settings file such as `~/.claude/settings.json`, using her own profile name:

```json
{
  "awsAuthRefresh": "aws sso login --profile my-profile"
}
```

The setting also helps in the morning, because Claude Code runs the same command at startup when it can't validate her existing AWS credentials. It concerns SigV4 authentication, where requests are signed with AWS credentials.